A monitoring script at a car-wash subscription service proves that storage is writable by dropping a tiny `ping.txt` into each top-level folder of every bucket and deleting it a minute later. A developer is about to add one more Google Cloud Storage bucket to its list.

That bucket backs customer-owned storage, the Enterprise Frontier Safeguards (beta) feature on Claude Platform that keeps a workspace's Sealed Safety Data in the customer's cloud account. It contains a folder named after the company's Anthropic organization ID, and objects in that folder must not be added, changed, moved or deleted. The probe would break that rule twice.

One exception exists: the team's response files, which belong under `review-responses/` inside the organization ID folder. A probe file isn't a response file, so the script has to stay out of that folder. Such changes can lose data or end Anthropic's access.